**The `slack_channel` settings level**

`slack_channel` is one of the settings levels listed under `sources.enabled`, `sources.environment_id` and `sources.guest_policy` in the `anthropic_beta_claude_tag_slack_channel` resource of the Anthropic Terraform provider, which is in public beta. Those `sources` attributes report where a Claude Tag setting comes from. This level holds a single read-only String, `slack_channel_id`, which is the channel's identifier and starts with `slch_`.

```text
sources.enabled.slack_channel.slack_channel_id
sources.environment_id.slack_channel.slack_channel_id
sources.guest_policy.slack_channel.slack_channel_id
```